For a long-running agent, savings of roughly a third were available from managing context in Anthropic's tests. The long triage run on Claude Sonnet 5 cost $1.09 USD with prompt caching, resized images and tool search already in place. The largest drop from there, 39%, came from the prune, whose threshold for rewriting a search result was 2,000 characters. A 32% drop came from compaction. One lever saved nothing on this job: the run cost 4% more with context editing.